**`base64.standard_b64encode` for Claude PDF requests (Python)**

Calling `base64.standard_b64encode(...)` on a PDF's bytes, then `.decode("utf-8")`, yields the string for the `data` field of a base64 `document` block in the Claude Messages API. The bytes can come from a local file opened in `"rb"` mode, or from a download made with `httpx2`, where `pdf_url` is the PDF's address.

```python
import base64
import httpx2

# Local file
with open("document.pdf", "rb") as f:
    pdf_data = base64.standard_b64encode(f.read()).decode("utf-8")

# Remote file
pdf_data = base64.standard_b64encode(
    httpx2.get(pdf_url, follow_redirects=True).content
).decode("utf-8")
```